# Scheduling cloud work from the Claude Code CLI

The `/schedule` command, also available as `/routines`, creates a cloud scheduled task through conversation in a Claude Code CLI session. A cloud scheduled task, formerly a routine, is a saved prompt with repositories and connectors that runs in the cloud. It is a research preview feature for Pro, Max, Ultra, Team and Enterprise plans, and its behavior may change.

The command can be run bare or with a description:

```text
/schedule daily PR review at 9am
/schedule tomorrow at 9am, summarize yesterday's merged PRs
```

The first line describes a recurring task and the second a one-off run. For a one-off, Claude resolves the time phrase against the current time and confirms the absolute timestamp before saving. Claude gathers the same information that the web dialog asks for and then stores the task in the user's account. A reply saying that authentication is needed, or that Claude can't connect to the remote claude.ai account, means that no task was created.

Behind the command is a tool named `RemoteTrigger`. In an interactive session in Manual mode, a permission prompt appears before Claude saves, changes or runs a scheduled task, and adding `RemoteTrigger` to the allow rules does not remove it. Switching to auto mode stops the prompts. In auto mode a classifier model, rather than the user, allows or blocks most actions.

The CLI handles the two non-schedule triggers differently. A GitHub trigger, which starts the task on repository events, can be added by asking Claude in the CLI or by editing the task on the web. An API trigger, which starts the task from an HTTP request, can be added only at claude.ai/code/routines, during creation or editing. The CLI can neither add one nor manage its token.